**Q: Does Anthropic train on, or sell, the business data I run through Claude for small business?**

Anthropic's Claude for small business page makes three statements on this. On training, it says: "By default, we don't train on your business data on Team and Enterprise plans." That statement describes a default, and it names only those two plans. On ownership, Anthropic says you own your inputs, outputs and data. On selling and competing, it says: "We don't sell your data or use what's in your tools to build products that compete with you."